One year separates the release of Anthropic's model for demanding reasoning and long-horizon agentic work from its earliest possible retirement. The release took place on November 9, 2026, with the status Active (latest), and retirement will come no sooner than November 9, 2027. These dates belong to Claude Fable 5.2, whose model ID on the Claude API is `claude-fable-5-2`.